**Runbook: approving a waiting tool call while the worker is down**

*Applies to:* a TypeScript worker for Claude Managed Agents (`client.beta.sessions`) that runs custom tools through Anthropic's reference loop. The worker requires `@anthropic-ai/sdk` 1.19.0 or later, because earlier releases lack permission policies on custom tools.

*Situation:* the worker has crashed, and a call whose `evaluated_permission` is `ask` is waiting for a person.

**Step 1.** List the session's events to find the call's ID.

```typescript
const events = await client.beta.sessions.events.list(session.id);
for (const event of events.data) {
  console.log(`${event.type}: ${event.id}`);
}
```

**Step 2.** Check for an existing `user.tool_confirmation` for that call. The crashed run may have sent one, and the first processed confirmation stands as the decision.

**Step 3.** If none exists, get the user's answer and send a `user.tool_confirmation` from your operator client, with the call's ID in `tool_use_id` and `result` set to `"allow"` or `"deny"`. The loop accepts it from a different client.

**Step 4.** Restart the worker, which reads call state from the session's events. Any tool that was mid-run at the crash executes again.

*Warning:* this path is equally open to a script that can use an API key, a Claude API access token or a self-hosted worker's cloud credentials, so keep those away from scripts.

*Exception:* a deployment that cannot isolate those credentials records the user's answer before sending it and runs an `ask` call only when the record allows it. There, write the answer to that record before step 3's send.